Elin, a freelancer making a conference kiosk, wants compact Python for the step between Claude asking for lookups and Claude giving its answer. Lookups may arrive separately or bundled.

The Claude Cookbook batch tool notebook (March 5, 2025) shows this step for the Messages API with the Anthropic Python SDK:

```python
tool_calls = [block for block in response.content if block.type == "tool_use"]
MESSAGES.append({"role": "assistant", "content": response.content})
MESSAGES.append({
    "role": "user",
    "content": [
        {
            "type": "tool_result",
            "tool_use_id": tool_call.id,
            "content": process_tool_with_maybe_batch(tool_call.name, tool_call.input),
        }
        for tool_call in tool_calls
    ],
})
response = client.messages.create(
    model="claude-sonnet-5-5",
    messages=MESSAGES,
    max_tokens=1000,
    tool_choice={"type": "auto"},
    tools=[weather_tool, time_tool],
)
```

`client` is `Anthropic()`, and `weather_tool` and `time_tool` define `get_weather` and `get_time`. `process_tool_with_maybe_batch` is client code: for `batch_tool`, an optional meta-tool wrapping several invocations, it runs each one and joins the outputs with newlines; any other tool it runs directly. The last call sends the updated history.